**Mac and Linux SSH sessions breaking after a Windows change**

SSH connections in Claude Desktop can fail on macOS and Linux after an administrator makes a change intended for Windows PCs. The cause is a Windows-style client path delivered to every device from a shared bootstrap server or the Enterprise Admin Console. Likewise, a `builtin` value sent that way moves Macs and Linux machines to the built-in SSH client. With a bootstrap server, the answer is to send Windows-specific values of `sshTransport` and `sshClientPath` to Windows devices alone.